**The contract-review skill is review-only in DocuSign**

The contract-review skill in Anthropic's Small Business plugin is review-only when it works with DocuSign through the DocuSign MCP connector. Its reference file, under the heading "What NOT to do", gives Claude three prohibitions:

- Never call `triggerWorkflow` or any action that moves the envelope forward in the signing process.
- Never call `updateEnvelope` to modify the document.
- Never call `createEnvelope`.

The tools it does direct Claude to use are `getEnvelopes` and `getEnvelope`, which list envelopes and fetch their details.